The metrics-review skill of Anthropic's Product Management plugin produces a review in seven parts. It opens with a Summary of 2-3 sentences covering overall product health, the most notable changes and a key callout. The remaining six parts follow in this order: Metric Scorecard, Trend Analysis, Bright Spots, Areas of Concern, Recommended Actions, and Context and Caveats.